An administrator at a logistics firm doesn't want Claude to pick up whichever tool servers employees or cloned repositories define in their own Claude Code files. So far this has been covered indirectly, because the firm has a server in `managedMcpServers`.

That coverage is temporary. A server in `managedMcpServers` keeps out MCP (Model Context Protocol) servers from users' and repositories' Claude Code files only until January 6, 2027, at the earliest. Claude Desktop v19.56994.1 (2026-12-22) added a dedicated key for third-party (3P) deployments, `strictPluginOnlyCustomization`, and the value `["mcp"]` keeps those servers out.

Order matters. The administrator first updates all devices to 19.56994.1, and then sets `strictPluginOnlyCustomization` to `["mcp"]`. With both steps done, MCP servers from user and repository files stay out after that date.